Making a string argument mandatory for a tool that Claude can call takes two entries: one gives the argument its type, and the other lists it as required. For a forecast tool that needs a city, the pair looks like this:

```json
{ "type": "object", "properties": { "city": { "type": "string" } }, "required": ["city"] }
```

In the Claude Messages API this object is the tool's `input_schema`. The definition is completed by a `name`, here `get_weather`, and a `description`, here "Get the weather forecast for a city."